Sending an email and creating an email are separate operations in the Zoom Mail API, although both use POST. The send request goes to `/emails/mailboxes/{email}/messages/send` and has the operation ID `send_email`. The create request goes to `/emails/mailboxes/{email}/messages` as `create_email`, and a GET on that shorter path lists the mailbox's emails as `list_emails`. All three appear in `references/mail.md`, the Zoom plugin's Mail reference in Anthropic's knowledge-work-plugins repository.